**Review comments on a team's onboarding draft for Claude Code auto mode**

The draft explains auto mode, in which a classifier model reviews Claude's actions in place of the developer. Four sentences need correcting.

> "Claude can only see files in the project."

Incorrect. In auto mode Claude reads files outside the working directories with no prompt by default; files on network paths are the exception. If we want the file tools to refuse outside reads, we set `permissions.blockReadsOutsideWorkingDirectories` to `true`.

> "Set a connector tool to Needs approval and Claude will ask."

Auto mode can use a **Needs approval** tool without asking. For cloud sessions a person starts, the setting that makes Claude ask first is **Always ask**, found at https://claude.ai/customize/connectors, if available.

> "The classifier blocks anything involving `.env` or security code."

Both have default allowances. Claude may read `.env` and send credentials to their matching API, and it may read, review, or write security-related code, configs, and threat models as part of a task. Please list the neighboring defaults as well: local file operations in the working directory, installs of dependencies declared in lock files or manifests, read-only HTTP requests, deletion of the exact jobs Claude created earlier in the same session, messages between agents in the same multi-agent session, and Claude in Chrome navigation to a trusted internal domain, localhost, or a URL the user named.

> "Once a host is approved for a sandboxed command, it stays open."

It doesn't. With the sandbox on, Claude can name the hosts a command needs on the command itself, the classifier reviews them along with it, and an approved list applies to that one command alone. Add that Claude Code refuses the host list when either `strictAllowlist` or `allowManagedDomainsOnly` is on.